Picking up work in a git worktree you chose to keep takes two pieces of information. One is the session ID Claude Code printed on exit. The other is the folder name inside `.claude/worktrees/`, rewritten so that each `+` becomes `/`. Go to the main checkout, your repository's primary working directory, and pass both values. For a folder called `feature-auth`:

```bash
claude --worktree feature-auth --resume <session-id>
```

The two Claude Code flags doing the job are `--worktree` for the folder and `--resume` for the session.